**A conversation between two engineers about Claude Fable 5.2 and geography**

Priya had inherited a document-tagging service built on Claude Fable 5.2, and she asked Marco whether choosing a cloud would limit her use of data residency, the controls for where Claude processes and stores data.

"The model won't limit you," Marco said. "Claude Fable 5.2, 5.1 and 5 are all supported on the Claude API, Claude Platform on AWS and Claude Models on Google Cloud (Anthropic managed). What differs is the set of APIs and settings."

She asked about AWS first.

"You get data residency in the Messages API and in Claude Managed Agents, and the models are the same for each. You can't configure workspace geo, the setting for where data sits at rest and where endpoint processing happens. Managed Agents sessions on Claude Platform on AWS run with workspace geo `"us"`."

"And the Anthropic-managed Google Cloud option?"

"That one has fewer controls. Workspace geo is fixed, and so are the workspace's settings for inference geo, meaning where the model runs. The Messages API is the one API listed for data residency there."

Priya had seen a HIPAA status beside the feature and wondered what it attached to. Marco explained that data residency is eligible for HIPAA readiness, and that the applicable endpoint is `/v1/messages` when the call includes `inference_geo`.

Her last question was about money. US-only inference on Claude 4.6 and later models costs 1.1x the standard rate, and she wanted to see that share separately. Marco pointed her to the Usage and Cost Analytics API, which breaks out usage and costs by inference geo.